A Claude Max, Ultra, or Team subscription carries a monthly grant of Claude API credits, meant for building and running the subscriber's own applications and agents. The grant is claimed by linking a Claude Console organization to the plan. From then on, the credits are delivered into that organization every billing cycle, or every month when the plan is billed annually. One boundary applies: the credits aren't available on any cloud platform.